**Q: I'm on call for this box. What restart, shutdown and log-size settings does the reference MCP tunnel compose file for Claude Platform come with?**

In the reference Docker Compose file for MCP tunnels (research preview), the `cloudflared` and `mcp-proxy` services carry identical settings for all three:

```yaml
restart: unless-stopped
stop_grace_period: 30s
logging:
  options:
    max-size: "10m"
    max-file: "3"
```

Each of the two has the restart policy `unless-stopped`, a 30-second stop grace period, and logging options that set `max-size` to `"10m"` and `max-file` to `"3"`. The `setup` service, which you run separately with `docker compose run --rm setup`, has none of these keys. The file is one reference approach, so check the values against your own operational needs.